**My agent's memory notes are too scattered to resume from. What am I doing wrong?**

*Claude is building an app over many sessions. It writes to the memory tool whenever it likes, and a fresh session can't tell where things stand.*

The trouble is the ad hoc note-taking. When a software project spans multiple agent sessions, plan the memory files deliberately instead of letting them accumulate as the work goes along. Under this multisession pattern, the files in `/memories` become a recovery mechanism: each new session picks up from the state that the previous session recorded. In practice, a first session establishes the files, such as a progress log and a feature checklist, and later sessions read them on opening and update the log before ending.